**When Anthropic's official marketplace disappears from Claude Desktop on 3P**

Anthropic's official marketplace, like any marketplace registered from a terminal, can be hidden in Claude Desktop on third-party (3P) if the organization hasn't provisioned it. In that state the app won't install or load plugins from any unprovisioned marketplace, though it keeps the installed ones on the device so that they load again when the restriction ends. Uploaded plugins and the organization plugins directory carry on as before. The cause is `userPluginMarketplacesEnabled` at `false`, and provisioning the official marketplace gives it to users who need it.